The error handler in a warehouse inventory agent switches on `error.details.error_code`. One morning it crashes on a 400 that has no such code.

The agent uses Message Threads, the Claude Messages API beta that retains a conversation between requests (header `message-threads-2026-08-12`). Some thread 400s carry no `error_code` at all. Two examples are a continue request without `previous_message_id` and a continue request that includes `system` or `tools`. In this agent, a shared request builder was setting `tools` to `null` on later turns, and even `null` is rejected.

A valid continue request sends only the messages since the previous response, omits both keys entirely, and names its predecessor:

```json
"thread": {"type": "continue", "previous_message_id": "<previous response id>"}
```

The `system` and `tools` fields belong on the create request, which begins the thread. The handler should also accept a 400 with no code and log it.